**Letting a Claude Code turn continue past permission prompts**

A permission prompt makes a tool call wait for an answer. Claude Code 2.1.319 introduced a way to skip that wait by refusing the call, so the turn carries on without it. The call is not approved; it is denied. This covers terminal sessions as well as subagents and teammates, and the setting that produces the behavior is named `permissions.denyInsteadOfPrompting`.